# Review comments on a draft Claude Code runbook

A teammate submitted this draft of fixes for Claude Code errors:

```text
1. EIO error: repeat the change right away.
2. File too large: ask Claude to use Edit.
3. Invisible characters: always strip them.
4. WebFetch says "Too many requests right now": no further detail is available.
5. git missing on a Mac: try again.
```

**Line 1.** The full text is `EIO: the drive did not confirm that it stored the new content`. A check comes first: confirm that the drive has free space and that it is working. Make the change again after that.

**Line 2.** There are two size messages, `The existing file is too large to overwrite (1GB limit)` and `File is too large to edit`. For both, the request to Claude is to change the file with a shell command.

**Line 3.** When an error says content `holds characters that you can't see or type`, removal is only one of two valid answers. The user tells Claude whether to keep those characters or remove them.

**Line 4.** More detail is available. Pressing `Ctrl+O` in the terminal reveals the full result Claude received from WebFetch, the page-fetching tool. Please list the other messages this applies to: `The site refused Claude's visit`, `The site's rules don't let Claude read this page`, `The site says this page doesn't exist`, `The site may be down, or Claude can't read this page's format` and `Something went wrong on our side, not on the site's`.

**Line 5.** The install step is missing. The message reads `git is not installed on this Mac. To install it, run xcode-select --install, then try again.` Put `xcode-select --install` ahead of the retry.